**Amazon Bedrock: a breaking change in Claude Mythos 5.2**

On Amazon Bedrock, Claude Mythos 5.2 differs from Claude Mythos 5.1 in a way that can break code: a request that fails the prefix check gets a 400 error. The check fails when `system`, `tools` or earlier messages change mid-conversation and thinking blocks are then sent back. If your code makes changes of that kind between requests, run the prefix check test, using `claude-mythos-5-2` as the model under test.